**Q: Are new artifact folders logged in the Compliance API? I'd like to know if a folder was made inside another one.**

They are. When someone creates a folder for Claude artifacts, `GET /v1/compliance/activities` returns a `claude_artifact_folder_created` activity. The new folder is identified by `claude_artifact_folder_id`, a tagged ID that takes the form "cfld_...".

For nesting, check `parent_claude_artifact_folder_id`. It holds the "cfld_..." ID of the folder that the new one was created directly inside, meaning the immediate parent only. If the folder was created in no other folder, the parent field is absent, so your code shouldn't expect it on every record.

```json
{
  "type": "claude_artifact_folder_created",
  "claude_artifact_folder_id": "cfld_...",
  "parent_claude_artifact_folder_id": "cfld_..."
}
```